**Q: Claude Code just botched a task for me. What's the first thing I should change?**

Look at the context you provided before touching any setting. Lydia Hallie of the Claude Code team gives this advice in her July 7, 2026 article on model and effort selection: the first instinct shouldn't be to adjust a knob. Check whether your prompt is too vague, whether Claude is connected to the right tools, and whether it is equipped with the right skills.

She also points to a warning sign. If you find yourself raising the effort level (the setting for how much work Claude does on a request) for a task that shouldn't need it, the fix is often upstream: in your context, in your CLAUDE.md, or in how the task is scoped.